**Taking a plugin back from Anthropic's directory**

Anthropic's directory lists plugins that people can add from claude.ai and use in chat, Cowork, and Claude Code. Authors submit them from a GitHub repository through the developer portal at claude.ai/directory/manage, and Anthropic checks each version before it can go live. Submitting is not a one-way step: an author can take a plugin back at any stage. The starting point is always the same. Open the portal, go to **Submissions**, and open the plugin's page. The control on that page depends on how far the submission has progressed.

The earliest stage is a draft, which has been started but not submitted. Its control is **Delete draft**, and selecting it takes the draft off your list.

The middle stage is a submission that is in review and has never been published. Here the portal offers **Withdraw submission**, which appears both in the page header and on the **Settings** tab. Withdrawing removes the submission from your list and takes it out of scanning and review. Nothing gets published.

The last stage is a plugin that is live in the directory. Its control, **Delist plugin**, sits inside the menu in the page header. Delisting asks the directory to stop listing the plugin, and the removal can take time to reach every Claude app.

| Stage | Control | Result |
|---|---|---|
| Unsubmitted draft | **Delete draft** | The draft leaves your list |
| In review, never published | **Withdraw submission** | Scanning and review end, and nothing is published |
| Live | **Delist plugin** | The directory is asked to stop listing it |